A full-stack developer has a well-defined ticket waiting in Jira and a related page in Confluence, and she would like software that can pick up the task and carry it through to tested code. Bito Wingman is a coding agent that executes complicated commands and takes action. Through its integrations with Jira and Confluence, Wingman can retrieve and understand scoped tasks. It can then write new code or refactor existing code, and after that compile, review and test it. Anthropic's case study on Bito said that Claude 3.7 Sonnet provided Wingman's advanced reasoning capabilities. For her ticket, the sequence that Wingman supports runs from retrieving the task, to writing or refactoring, to compiling, reviewing and testing.